The migration checklist for a course-authoring platform ends at "traffic flows on the new billing path." The instructors' old secrets are still in the vault, kept "just in case."

One step is missing. Moving a customer from their own Claude API key to Linked billing, in the Claude Platform OAuth beta (which can change), has three steps:

1. Link the customer and store their `connection_id`.
2. Bill their requests as your operator service account, with `bill_to: "user_profile"` in `billing_policy`.
3. Delete the API key that you stored for them, and tell the customer that you did.

For the course platform, finishing the third step means removing each instructor's key from the vault and sending that instructor a message saying that the key was deleted.